Mods in Claude Code, Anthropic's agentic coding tool, gained several interface features in version 2.1.337. A mod's pane can use `overflowY="scroll"`, `ui.key` supports unbound chords, a running `Progress` shows a spinner, and file paths in a mod's Markdown are clickable. The release also added picture cards: in the terminal, a `Button` can hold `Box` and `Image` elements as one control.

```
overflowY="scroll"
```